Diego configures a team of specialist helpers in Claude Code and spots two surprises after an update. One helper has a different set of to-do tools than the main conversation. Another can suddenly use only a few tools from the company's shared tool server.

These helpers are subagents, and Claude Code 2.1.359 (January 5, 2027) changed them in two ways. First, a subagent gets the task-tracking tools based on its own model, not on the session's model, so Diego checks which model each subagent is set to use.

Second, the release changed subagents that use the organization's MCP server in place of their own. If such a subagent's `tools` list names some of that server's tools, the subagent is limited to those. Diego's list named three, so the subagent got those three. To give it another tool from that server, he adds that tool's name to the `tools` list.